**The marker-comment rule in the anthropic-sdk-typescript CLAUDE.md**

The CLAUDE.md of anthropics/anthropic-sdk-typescript has a rule about comments that label where code came from: "Don't add a comment that marks code as hand-written or as generated." It covers both kinds of label. For a comment of this sort that already exists, the instruction is to remove it from a block that the contributor is already editing. The rule sits among those that every generated repository for this API shares.